**One turn, traced: four browser actions and a failed click**

An application uses the Claude API's browser toolset (`browser_toolset_20260801`) to look up a train timetable, and it handles the calls without the SDK's toolset class. Because browser use is client-side, nothing happens in the browser until the application performs it.

The toolset is made of member tools, and one assistant turn often requests several. Each request is a `tool_use` block. Its `name` is the member tool, it carries `"toolset_name": "browser"`, and its `input` holds only that member's parameters. In this turn the four blocks are named `navigate`, `left_click`, `type` and `screenshot`.

The application runs them in the order given. Navigation works, but the click fails, so execution halts and the last two actions never run. The next `user` message still holds four `tool_result` blocks:

| Call | Ran? | `is_error` | Result text |
|---|---|---|---|
| `navigate` | yes | not set | the outcome of the navigation |
| `left_click` | failed | `true` | a description of the failure |
| `type` | no | `true` | `Not executed: an earlier action in this turn failed.` |
| `screenshot` | no | `true` | `Not executed: an earlier action in this turn failed.` |

Each of the four results echoes `"toolset_name": "browser"`. The sentence in the last two rows is fixed wording and must match exactly, while the description for the failed click is written by the application. Had the application returned only the first two results, the API would have rejected the request, since each call needs an answer.